**`list_run_test_cases` and `update_run_test_case` in TestDino**

`list_run_test_cases` and `update_run_test_case` are the case-level pair among TestDino's manual-run tools. The `testdino-manual-runs` skill in the TestDino plugin tells Claude to call `list_run_test_cases` before changing any individual case in a run. The change itself is then made with `update_run_test_case`, which does three things: it assigns a case, changes the case's result, or updates elapsed time. These are steps 5 and 6, the last two in the skill's preferred flow.